**Can a lower-priority managed file block an MCP server when Claude Code picked the MDM policy as its source?**

It can, on Claude Code v2.1.273 or later. Under the default `"first-wins"` behavior, Claude Code takes most keys from the single managed source it selects, but `deniedMcpServers` is read from every admin source. An entry in your managed settings file applies even though the MDM policy outranks that file.

`disableClaudeAiConnectors` follows the same rule, with the same version requirement: one `true` in any admin source takes effect.

```json
{
  "disableClaudeAiConnectors": true
}
```

An admin source means remote settings (server-managed settings from claude.ai or a Claude apps gateway), an MDM or OS-level policy, or managed settings files. The Windows HKCU registry isn't one, because users can write to it.